A Microsoft 365 Copilot user who wanted an Anthropic model behind in-depth research gained that option on September 24, 2025, on the condition of opting in. After opting in, the user could select a preferred model for Microsoft's Researcher agent. The Claude model named for Researcher at that launch was Claude Opus 4.1.